Seven numbered sections follow the executive summary when a team has no captured house structure for its Privacy Impact Assessments. The document describes the processing, states the lawful basis, traces the data flow, checks consistency with the privacy policy, lists risks and mitigations, covers data subject rights, and ends in a recommendation. This outline is the default template of pia-generation, a skill in the privacy-legal plugin within Anthropic's claude-for-legal GitHub repository.